**Writing a "must include" clause as a moderation rule**

A clause saying that a gambling creative must display a helpline states a requirement, yet rules in the Claude Cookbook content moderation pipeline describe what is wrong. Like linter and firewall rules, they fire on a breach. The requirement is turned around so that the absence of the helpline triggers the rule, and that negated assertion goes in the rule's `when` key:

```json
{"when": {"not": {"field": "disclaimer_text", "op": "regex", "value": "1-800-GAMBLER"}}}
```

Without the `not`, the rule would fire on creatives that do show the number. The helpline rule is synthetic and is not compliance guidance.